After trace data from Claude API calls reaches the service a developer picked, Anthropic no longer holds it, and that service's own retention and access controls apply. Spans emitted by the SDK go directly from the developer's environment to the exporter. A span's zero data retention (ZDR) status matches the feature that generated it. Organizations with HIPAA readiness can export metadata, but the feature is not HIPAA eligible. This is OpenTelemetry export for `/v1/messages`, which is itself rated ZDR eligible.